An application that hopes to recover its GitHub token by reading it back from the API will not find it there. Claude Managed Agents (beta) accepts the credential when a repository is attached to a session but never echoes it in API responses. What it accepts is a GitHub Personal Access Token with repository access, and supplying one is mandatory. The field that carries it is `authorization_token`, on the `github_repository` entry in the session's `resources`.